Don't count on a conflict error to catch every overlapping edit in the Claude Tag API, a beta for Claude Enterprise organizations. If another change finishes after you read a resource but before you write, no conflict is reported. The API flags the narrower case, where the resource is altered or removed during your request itself. Recovery is to fetch the resource afresh, decide whether your change still makes sense, and send it again if so. That narrower case is reported as a `409` with no error code.